A chief financial officer at a small gaming studio asks Claude Code for a link to the transactions of "the payroll wallet." She knows the wallet by its nickname, but the link's `internalAccounts` filter expects a numeric database ID that she has never seen.

The tres-ledger-link skill in the TRES Finance plugin for Claude Code covers this gap. Multi-select filters in a TRES Finance ledger URL, such as `internalAccounts`, `assets` or `tags`, take exact IDs. When Claude does not know the exact ID for one of these values, the skill tells it to look the ID up first by querying what it calls the BFF through the `execute` MCP tool. Its instruction is "Do **not** guess." The skill warns that a wrong filter value silently produces a broken or empty view, so Claude builds the URL only after finding the real ID.